**Q: Which phrases trigger the Zoom plugin's Contact Center skill?**

The `build-zoom-contact-center-app` skill, in the partner-built Zoom plugin of the anthropics/knowledge-work-plugins repository, declares ten trigger phrases in its front matter:

```yaml
triggers:
  - "contact center sdk"
  - "zoom contact center"
  - "zcc"
  - "engagement context"
  - "engagement status"
  - "campaign sdk"
  - "scheduled callback"
  - "getengagementcontext"
  - "onengagementstatuschange"
  - "zoom contact center app"
```

Several name the product or its SDK, such as "zoom contact center", "zcc", "contact center sdk" and "zoom contact center app". Others name topics: "engagement context", "engagement status", "campaign sdk" and "scheduled callback". The remaining two, "getengagementcontext" and "onengagementstatuschange", are single lowercase words. All ten belong to this reference skill for Zoom Contact Center integrations.